After updating Claude Code, a backend developer at an energy company finds that a newly added capability fails for her, while a friend at another firm uses it without trouble. Her company sends all Claude Code requests through an in-house proxy that nobody has updated since it was installed.

The proxy is an LLM gateway, a service between Claude Code and the model provider, and it is a likely suspect. Claude Code adds capabilities with each release, and a gateway that doesn't forward them breaks the corresponding features.

This is the tradeoff of running a gateway: it becomes infrastructure that the organization operates. Anthropic doesn't maintain third-party gateway products, so her platform team needs to keep the gateway product updated as Claude Code evolves. Claude Code's gateway compatibility guide covers what a gateway has to forward.